May 7 in San Francisco, May 20 in London and June 11 in Tokyo each fall one day after a Code with Claude date in the same city (May 6, May 19 and June 10). Anthropic set those following days for its second event, meant for independent developers and early-stage founders, which it calls Extended.